**Questions and Answers on Safety and Oversight in RileyBot**

RileyBot is an AI learning assistant for K-12 (school-age) students that runs on Claude. These answers draw on Anthropic's case study and on its architect, Adam Webster.

**Why should a school offer an AI tool at all?**
The case study argues that when schools do not help students use AI safely and productively, the students will likely use AI tools on their smartphones, outside any school oversight.

**Why not adopt an existing product?**
Webster's view is that most educational tools are an afterthought. Companies build their main product first, he said, and create a school version later.

**Has RileyBot always used Claude?**
No. It launched on one of OpenAI's GPT models, and according to the case study the team soon discovered insufficient safety measures for younger students. Claude was the compliant solution it found afterward. Two things set it apart in the case study's account: a robust safety focus, and Anthropic's willingness to engage on educational use cases.

**How was use by young children handled?**
Webster said Anthropic immediately had its trust and safety team evaluate and approve RileyBot's use case, and that Anthropic provided clear guidelines for working with students under 13. In his words, this "opened up a whole new generation of learners."

**What can adults see?**
RileyBot uses Claude to flag inappropriate content so that a teacher can review it. Parents get visibility into their children's AI interactions.

**How do students interact with it?**
They can hold voice conversations with RileyBot, and they can upload photos of their work to receive feedback.